**`cowork-plugin-management`**

`cowork-plugin-management` is a plugin in Anthropic's knowledge-work-plugins repository that creates new plugins or customizes existing ones for an organization's tools and workflows. The README offers it as one of two ways to build plugins for roles and workflows that the repository has not covered yet. The other way is to follow the structure that every plugin shares: a manifest at `.claude-plugin/plugin.json`, tool connections in `.mcp.json`, explicitly invoked slash commands in `commands/`, and automatically used domain knowledge in `skills/`.